Keeping a server list across container runs has a side effect for anyone using MCP Inspector v2 in Docker: credentials start landing on disk. Root, each member of the host's `docker` group (equivalent to root), and whoever gets hold of a backup, snapshot or copy of the volume can then read them, because they are unencrypted unless you supply a key. The trigger is mounting a volume at `/home/node/.mcp-inspector`, and the file the Inspector writes there is `secrets.json`.